Which subjects do rivals publish on while your company stays silent, and where is it the other way around? Are there content formats they use that you could take up? What keywords or themes do they own, and which opportunities have they missed? When a user runs `/competitive-brief` in the marketing plugin from Anthropic's knowledge-work-plugins repository, the resulting competitive brief addresses these questions under the heading Content Gap Analysis.